The `acted_through` field on a `claude_chat_updated` activity (Claude Compliance API, `GET /v1/compliance/activities`) can be `claude_tool`, `unspecified` or null. It describes software known to have updated a chat's metadata for the actor. `claude_tool` marks a rename made through Claude's built-in tool for renaming chats, and the field is omitted otherwise. Its absence does not show that a person made the update. Values may be added over time, so code that reads the field should accept values beyond these.